An animal rescue's communications lead, Ingrid, has two audiences for the same set of AI rules. Trustees expect a formal, complete document, while website visitors need something short and readable. Her plan was to get one long draft, then cut it down and reformat it by hand.

She can instead name the output formats when she asks Claude for the policy. The example prompt in Claude Academy's "Generate an AI policy" use case ends with this request:

```
I need a comprehensive policy document (Word) and a simpler version for our website (md). Make these professional and board-ready with sophisticated formatting.
```

Here "md" means Markdown. Ingrid puts these lines at the end of her prompt, after the organization's context and the list of policy sections, so that a single request covers the board-ready Word document and the simpler web version.